Failures during a customer-managed encryption key outage take more than one form in the Plugins API for Claude Enterprise. An upload, download, or served-version change returns `400` with `cmek_key_network_blocked` or `cmek_key_disabled`, a library marketplace delete can return `400 cmek_key_disabled`, and a read normally succeeds with five encrypted fields set to `null`. A client written around only those outcomes is incomplete, because each of these requests has one more possible result while the key is unavailable: HTTP `503`.